**Question:** Stored CA deleted on our Helm-based Claude Enterprise MCP tunnel. What flag or values change makes setup run again? Should I bump the chart while I'm there?

**Answer:** Change nothing more. After you delete a setup-created certificate authority (CA), upgrade at the chart version and digest from your records, with no further edit:

```bash
helm upgrade mcp-tunnel \
  oci://us-docker.pkg.dev/anthropic-public-registry/charts/tunnel:<chart-version>@<chart-digest> \
  -n mcp-tunnel \
  -f values.yaml &&
  kubectl -n mcp-tunnel rollout status deployment/mcp-tunnel &&
  kubectl -n mcp-tunnel get pods -l app.kubernetes.io/component=gateway
```

With Argo CD, start a manual sync instead. Run this right after the deletion, since nothing can renew the server certificate until setup passes. If setup fails, correct the error and run it again before you continue. An install with a different name uses that name in place of `mcp-tunnel`.